Before installing anything, Raj, who owns a small furniture wholesale business, wants to know which of his questions a single daily page could answer and where the numbers would come from.

The business-pulse skill in Anthropic's small-business plugin covers five areas on its one-page snapshot, each tied to named tools:

- **Cash position** comes from the ledger, meaning the accounting system: MYOB, NetSuite, QuickBooks, Xero, or Zoho Books.
- **Sales trend** comes from PayPal, Square or Stripe.
- **Pipeline movement**, the progress of deals, comes from HubSpot.
- **This week's commitments** come from Calendar.
- **Urgent watch-list items** come from Gmail or Microsoft 365 and from Slack.

Raj keeps his books in Xero and takes payments through Stripe, so with both connected, those two would supply his cash and sales lines.